Before writing any code, a ski-resort operator's developer is picking a language for a service whose functions, such as a lift-queue lookup and a snow-depth check, will be called as tools by a Claude Managed Agents agent. The team knows Java and Go, and wants each function run to show up in its traces without hand-written timing code.

This requirement points to Go. With OpenTelemetry tracing set up, the Anthropic SDKs for Python, TypeScript, and Go trace each tool that their session tool runner runs. The session tool runner is the SDK part that runs tools for a Managed Agents session. Java isn't among those three SDKs.

```bash
go get github.com/anthropics/anthropic-sdk-go/v2@latest
```

In Go, any spans that a tool creates should start from the `ctx` that the tool runner passes to it, so that they nest under the tool span. Tools that the API runs fall under API tracing.